**Q: Our customer says they'll answer their remaining Safety Cases next week. I wanted to archive their linked workspace this Friday. Problem?**

Yes, so hold the archive. When you delete an Enterprise Frontier Safeguards (EFS) customer's user profile on Claude Platform, the customer should respond to open Safety Cases, and you should wait until those cases close, before archiving any linked workspace. A submitted response isn't the milestone to watch for. Closure is.

The reason is the bucket. Archiving detaches the workspace's bucket, and after that Anthropic might not read a response. Since archiving can't be undone, you couldn't reverse it next week to let the replies through. What you can do on Friday is stop every request that carries the user profile ID, which comes first in the procedure anyway.